`$client->beta->sessions->resources->add()` is the method in the Claude PHP SDK that attaches one more file to a Managed Agents session that is already open. It lives in the SDK's beta namespace. The session ID is the first, positional argument, followed by the named arguments `type: 'file'` and `fileID`, which takes the ID of an uploaded file. The return value is a resource object whose `id` has the form `sesrsc_01ABC...`.

```php
$resource = $client->beta->sessions->resources->add(
    $session->id,
    type: 'file',
    fileID: $file->id,
);
echo "{$resource->id}\n"; // "sesrsc_01ABC..."
```